**Q: I came across "procedure-coding" in Anthropic's healthcare repo. What does it do, and can our billing team rely on it without checking?**

The procedure-coding skill is part of the Claude for Healthcare plugin in the GitHub repository anthropics/healthcare. It reads encounter documentation and assigns procedure codes from two code sets, CPT and HCPCS Level II.

Your team should not rely on it unchecked. The plugin's README describes everything in the plugin, this skill included, as experimental, under active development and provided as-is for evaluation against test or sandbox systems. It is not validated for clinical use, is not a medical device, and should not drive patient-care or coverage decisions without qualified human review.